**Q: Our analysts already have the `earnings-reviewer` plugin in Cowork. I've been assuming the `managed-agent-cookbooks/earnings-reviewer` folder in `anthropics/financial-services` is a separately written agent with its own prompt. Is that so?**

No, the two share one source. The `managed-agent-cookbooks/earnings-reviewer` directory is the Managed Agent cookbook for `POST /v1/agents`, and it uses the same source as the `earnings-reviewer` Cowork plugin. Anthropic's repository ships every agent in two forms: a Cowork plugin that analysts install, and a Claude Managed Agent template that a platform team deploys. Each cookbook directory is a deploy manifest that references the canonical system prompt and skills of the matching plugin, which leaves a single source of truth. What differs is the surface on which the Earnings Reviewer runs, while the agent and its skills stay the same.